A user who has a PowerPoint template and wants it turned into a reusable, self-contained skill can do this with a slash command that Anthropic publishes on GitHub. The repository is anthropics/financial-services, which bundles skills, slash commands and data connectors into vertical plugins, grouped by financial-services vertical. Among those plugins is financial-analysis, and the command that builds a PPT template skill from the user's own file is named `ppt-template`. Its instructions are stored at `plugins/vertical-plugins/financial-analysis/commands/ppt-template.md`.